**Users upload big images, and we send them to Claude as they are. Where does that show up in a savings estimate?**

Oversized media belongs to the input-hygiene estimate. Input hygiene means cutting the input tokens a Claude API request carries without lowering output quality. Its savings ceiling, the most the cleanup could save, is the share of input spend that goes to reference material, tool schemas or oversized media and that could be removed or deferred. Your images count to the extent that they are larger than the task needs. Check inlined reference documents and tool schemas the same way, and leave out whatever must stay in every request. If your prompt-caching estimate claims some of the same tokens, deflate the lower-ranked ceiling so they are not counted twice.